**`transcript_insights` in skill-creator's `analysis.json`**

`transcript_insights` is an object in `analysis.json`, the file that holds the post-hoc analyzer's output in the skill-creator plugin (anthropics/claude-plugins-official). It contains two strings, `winner_execution_pattern` and `loser_execution_pattern`. They summarize the sequence of steps in the winning run and in the losing run. The schema's sample writes both as chains of steps joined by arrows:

```json
"transcript_insights": {
  "winner_execution_pattern": "Read skill -> Followed 5-step process -> Used validation script",
  "loser_execution_pattern": "Read skill -> Unclear on approach -> Tried 3 different methods"
}
```